Every December, Gareth updates by hand when his garden-supply company's support line is open and which days it shuts. This year he asks a colleague to script it: read the current schedule from Zoom Contact Center first, then change it.

Two classic OAuth scopes divide that work, each being a named permission linked to a set of APIs. The Zoom plugin's classic scopes reference in anthropics/knowledge-work-plugins lists `contact_center_operating_hours:read:admin` ("View all contact center operating hours information") with List business hours, Get business hours, List closures and Get a closure set. For changes, it lists `contact_center_operating_hours:write:admin` ("Manage all contact center operating hours information"), which covers creating, updating and deleting business hours and creating, updating and deleting a closure set. Since the script both reads and edits, Gareth's colleague requests the two scopes together.